A team that needs the same embedded Zoom meeting capability on Android, iOS, macOS and Unreal, with behavior and auth patterns that match across all four native stacks, has a dedicated flow in the partner-built Zoom plugin for Claude. That plugin is part of the anthropics/knowledge-work-plugins repository on GitHub, and the use case is titled "Native Meeting SDK Multi-Platform Delivery."